A developer building a coaching tool for sales calls watches her logs and sees a notice each time someone switches on a camera, yet no picture of that person ever reaches her app. She is using Zoom RTMS, which delivers a meeting's audio, video and transcript data over WebSocket connections.

The RTMS troubleshooting guide in the partner-built Zoom plugin, part of Anthropic's knowledge-work-plugins repository, explains the gap. The events `PARTICIPANT_VIDEO_ON` and `PARTICIPANT_VIDEO_OFF` only report whose camera is currently available. They do not automatically switch the data socket to that participant, so receiving `PARTICIPANT_VIDEO_ON` produces no frames by itself. Her app has to treat the event as a list of candidates and then ask for one of them: open the video media socket with `VIDEO_SINGLE_INDIVIDUAL_STREAM`, pick a `user_id`, and send `VIDEO_SUBSCRIPTION_REQ`.